**A session that stays `running` after the agent stops**

A Claude Managed Agents (beta) session can report `running` even though its agent has stopped. This can happen with async tools on, when an error or a model refusal halts the agent. Under async tools the agent issues tool calls from short scripts it has written, and stopping the agent doesn't necessarily close them. The continued `running` state in this case comes from the scripts that remain open.